Every time he edits the YAML file that lists his servers, a developer for a tool-lending library reboots the whole laptop, unsure what else would pick up the change. His newest edit adds an entry for a loan-history server that Claude should be able to call.

His setup is the Docker Compose quickstart stack for MCP tunnels on Claude Platform (research preview, access by request), which makes a private MCP server reachable from Claude. The entries he edits are routes in `config/mcp-proxy.yaml`, the configuration of the tunnel's proxy container. After a new route is added there, the step that follows is a restart of that one service, `mcp-proxy`:

```bash
docker compose restart mcp-proxy
```

The server that the route points to must also be defined in `docker-compose.yaml` or running on the same Docker network as the stack.